"How do I tell Terraform that only this one resource should use my admin sign-in?" asks a developer on a construction estimating tool. His configuration already manages Managed Agents resources through an unaliased provider block, and now it has to create a Claude API workspace as well.

With Anthropic's Terraform provider, he adds a second block with an `alias`. Its `profile` argument names the organization-level profile, which comes from `ant auth login --profile admin --scope org:admin`. Every organization resource or data source then points at that block in its own `provider` line:

```hcl
provider "anthropic" {
  alias           = "admin"
  organization_id = var.organization_id
  profile         = "admin"
}

resource "anthropic_workspace" "research" {
  provider = anthropic.admin
  name     = "research"
}
```

The aliased admin block can't set `workspace_id`. A resource written without the `provider` line would use the default block instead.